A finance manager's notes for Claude have turned into a chain: the main file points to a second file, which points to a third. One of them is 300 lines long with no overview at the top.

The skill-creator skill in Anthropic's financial-services GitHub repository sets two guidelines that apply. Both concern reference files, the documentation a skill loads into context as needed alongside its main file, SKILL.md.

The first is to avoid deeply nested references. References stay one level deep, and all reference files link directly from SKILL.md. She therefore adds a direct link from SKILL.md to the third file instead of reaching it through the second.

The second concerns length. A reference file longer than 100 lines should open with a table of contents, so that Claude can see the full scope when previewing it. Her 300-line file gets one.